**Account binding of `claude-fable-5-2` thinking blocks**

A `thinking` block produced by Claude Fable 5.2 (`claude-fable-5-2`) holds the model's reasoning and is tied to the account under which it was generated. The API drops such a block when it came from another account. Stored conversations are where this shows up: to preserve their reasoning on replay, send each conversation through the account that originally produced it, or through an account linked to that one.